**Q: IP clauses, open source licenses, renewal dates. Which Claude for Legal commands?**

All three sit in the ip-legal plugin of Anthropic's Claude for Legal repository:

- `/ip-legal:ip-clause-review` reviews IP clauses, covering assignment, license and warranties.
- `/ip-legal:oss-review` runs an open source license compliance check.
- `/ip-legal:portfolio` tracks deadlines and renewals across an IP portfolio.

The plugin also has a scheduled agent, ip-renewal-watcher, which produces a weekly report of IP portfolio deadlines. It is listed as scheduled rather than under a slash command, so `/ip-legal:portfolio` is the command you invoke yourself, while the agent supplies the weekly report. The output of each is a draft that an attorney must review.